**I passed `checkout: "release"` as a plain string in my head, then wondered: what shape does Claude Managed Agents really expect for picking a GitHub branch?**

It expects an object with a `type`. On a `github_repository` session resource, the optional `checkout` field takes one of two forms, shown here in TypeScript:

```ts
checkout: { type: 'branch', name: 'release' }
checkout: { type: 'commit', sha: '...' }
```

The branch form carries the branch in `name`, while the commit form carries a specific commit in `sha`. If you leave `checkout` out, the session checks out the repository's default branch, so you only need the field when you want a different branch or an exact commit.